**`/clear` in Claude Code**

`/clear [name]` starts a new Claude Code conversation with empty context. Its aliases are `/reset` and `/new`. The optional name applies to the conversation you are leaving: it labels that previous conversation in the `/resume` picker. You can return to the earlier conversation with `/resume`, or, within the same Claude Code process, restore it from the rewind menu's previous-session entry.

```
/clear auth-refactor
```